**Q: Tried a wildcard like `"pdf-*"` in the `skills` option to grab a family of skills and got an error. TypeScript Agent SDK. How should I do this?**

Wildcards aren't accepted. The `skills` option limits which skills the main agent has, and it takes either `'all'`, which enables every discovered skill, or a list of exact skill names. Starting with Agent SDK v0.3.221, malformed and wildcard-form names cause an error before the Claude Code process even starts.

Spell out each name. If you also pass the `tools` option, that list must include `'Skill'`:

```typescript
import { query } from "@anthropic-ai/claude-agent-sdk";

const result = query({
  prompt: "Process these documents",
  options: {
    skills: ["pdf-split", "pdf-merge"],
    tools: ["Bash", "Skill"],
  },
});
```

The two skill names above are placeholders for your own.